Deepgram is a North American software startup that builds speech models letting software hear and talk. Its products include real-time speech-to-text, text-to-speech, and a Voice Agent API that has Claude built in. Anthropic's customer case study reports that Deepgram also rebuilt its own engineering on Claude from end to end. The company calls that effort DG2, and it began after Deepgram concluded that it had to rebuild as an agentic company or get out-shipped.